**Q: I'm writing a switch statement over the `action` field of `mcp_directory_server_updated` from the Claude Compliance API. Is the list of values fixed?**

Don't treat it as fixed, because values may be added over time. In `GET /v1/compliance/activities`, `mcp_directory_server_updated` records that the organization changed its MCP (Model Context Protocol) directory listing, identified by `mcp_directory_server_id`, and `action` says what changed. There are seven values:

- `edited`
- `submitted`
- `pending_edit_discarded`
- `credential_set`
- `credential_rotated`
- `credential_cleared`
- `unspecified`

The first three concern edits and review of the listing, and the three `credential_` values concern a sign-in credential stored for it. Give your switch a default branch so that an unfamiliar value does not break the integration.